**Q: I changed `id_token_signed_response_alg` in my client config, yet the Claude ID tokens still come back with the same `alg` in the header. Is the setting being ignored?**

That setting isn't a request to Anthropic. An algorithm option in your own library or service decides only which signatures that library or service accepts. How Anthropic signs ID tokens for Sign in with Claude (in beta) depends on one thing: your app's **ID token signing algorithm** setting on the **Settings** tab in the Claude Console. It stays ES256 until someone with the Admin role switches it to RS256. So the header's `alg`, which names the signing algorithm, changes only after that Console switch, whatever your client configuration says.